**Decision guide: ops responder, engineering agent or specialist team**

The examples bank of launch-your-agent, Anthropic's Claude Code skill for building on Claude Managed Agents, offers founders three archetypes for multi-step work. The trigger and the division of labour tell them apart.

**If the work begins with an alert or event and a person must sign off,** the match is "Ops responder with approval". Its first version investigates, drafts the fix or pull request (PR), and then stops and waits for human approval. The pattern comes from the sre_incident_responder cookbook. Later steps are to wire it to the founder's alerting webhook, give it custom tools into their backend, and add always_ask gates.

**If the work begins with an issue and ends in a PR,** the match is "Engineering agent: issue → PR". This agent takes the issue, fixes it, opens the PR, and recovers when CI (continuous integration) or review pushes back. Two cookbooks stand behind it, CMA_orchestrate_issue_to_pr and fix_failing_tests. It can grow by adding GitHub MCP plus a vault for credentials, by triggering from the founder's tracker, and by making a grounding pass over an unfamiliar repo first, as in explore_unfamiliar_codebase.

**If the work splits into separate roles,** the match is "Specialist team". A coordinator delegates to a small roster of scoped specialists (research / review / write) that work in parallel, following the CMA_coordinate_specialist_team cookbook. The bank suggests per-specialist models and tools next, plus an escalation tier on Opus.

Both of the first two can produce a PR. The ops responder is defined by its pause for approval, while the engineering agent is defined by its recovery after CI or a reviewer objects.